Nine tools are listed in the Claude marketplace for one classroom connector, and their names can be grouped by the words they share. Three mention a boost activity: `create_boost_activity`, `get_boost_activity` and `finalize_boost_activity`. Two mention a teaching resource: `create_teaching_resource` and `get_teaching_resource`. The other four stand alone: `generate_next_ideas`, `create_batch_feedback_assignment`, `list_standards` and `get_teacher_context`. All nine belong to Brisk Teaching, the connector for Claude that turns teachers' ideas into student activities, standards-aligned materials and teaching resources.